Input at $2 per million tokens and output at $10 per million tokens are the Claude Platform prices of Claude Sonnet 5.5. Writing to the prompt cache on this model costs $2.50 per million tokens and reading from it costs $0.10, both at a 5-minute time to live. Customer-facing agents, multi-tool workflows at scale, everyday coding and developer loops are the uses Anthropic gives for Sonnet 5.5, which it calls a high-performance model for coding and agents.